A `limited` cloud sandbox in Claude Managed Agents (beta) is one whose environment restricts outbound traffic, with `allowed_hosts` naming the hosts it may contact. Code in such a sandbox can call the Claude API once `allowed_hosts` lets it reach `api.anthropic.com`. Network access does not guarantee success, though. The Claude API turns away some of these calls, and the outcome depends on two things: what the call does, and which organization owns the key it uses. Until December 14, 2026, the set of rejected calls is smaller.